**Q: When did Anthropic add inline DLP to Claude Enterprise, and can customers use it yet?**

Anthropic announced the feature, called inference hooks, on August 5, 2026, and made it available in beta to Claude Enterprise customers that same day. DLP stands for data loss prevention, and "inline" means the check happens in the path of the request: the organization's DLP server decides whether to allow or block content, and Claude enforces that decision in real time. At launch the status was beta, and the customers named were those on Claude Enterprise. Anthropic directed them to its documentation to configure their DLP server and start enforcing policy.